A developer of a research assistant collects speed tips from a colleague whose app calls the Claude API directly. His own project runs on the Agent SDK, and he cannot find where in his code several of the tips would apply.

A latency lever is a change that can shorten the wait, and two things limit which ones he can use. The available levers differ by platform, so the platform his project runs on has to be identified first. Also, when a project runs on a framework such as the Agent SDK or Managed Agents, the framework sets many of the levers.

His first step is to read the code for the platform, the model and settings in use, and whether it streams and caches. He then sorts the levers into those the framework sets and those his code controls, and spends his measuring effort on the second group.